**Teacher Plan and Student Pages Compared: `k12-lesson-differentiation`**

Anthropic's `k12-lesson-differentiation` skill for Claude for Teachers writes for two audiences. The teacher plan explains the reasoning behind a tiered lesson, while the three tier documents go to students. The skill's output contract treats the two very differently.

| Topic | Teacher plan | Student tier documents |
|---|---|---|
| Tier names | Labels such as "Below (Group A)" | Group A, Group B or Group C only |
| Level wording | Connects letters to levels | None in the `eyebrow` |
| Instructional-design terms | Treated as teacher words | Never used |
| Grouping basis | Required under check P8 | Not part of that check |
| Design rationale | Required under check O4 | Not part of that check |

Group A is the below tier, Group B the at tier and Group C the above tier, and a student document's `title` carries the letter. The reason for keeping design vocabulary off worksheets is that teacher words there read as labels about the student rather than for the student. So "CER" is spelled out as Claim / Evidence / Reasoning, and words like "scaffold," "tier," "misconception" and "differentiation" give way to student phrasing such as "Try this together."

The plan carries two obligations of its own. Check P8 looks at the `Flexible Grouping` section, which must give the evidence behind tier assignments, for instance a specific prior exit ticket or a diagnostic score. A blank or generic statement fails. The section also has to say outright that assignments can be revised on formative evidence from this lesson and are not a standing ability track.

Check O4 requires sections titled `Why this works (1)` and `Why this works (2)`. Each must identify one specific tier design choice and give its reason, and a generality like "scaffolds help learners" fails. Page caps are no excuse for removing them.